To tell whether an IAM permission on Claude Models on Google Cloud (Anthropic managed) is read-only, look at the part after the dot: read-only permissions end in `get` or `list`. The documented set spans 118 API routes with 74 permissions, and an organization might find that certain of those routes aren't available to it. Each permission name pairs a resource with an action, as `messages.create` does, a pattern known as the short form `resource.verb`.